# Design Note: One Shared Setup for People and Agents

**Purpose.** This note describes how to arrange a team's work when an AI agent joins it, following Claude Academy's course "Building Effective Human-Agent Teams."

**Background.** The best human-agent teams are very intentional about their practices and norms. Four things mark them out: clear roles, a written north star (the goal that the team works toward), the right information access, and trust. An all-human team is helped by the same four things, and bringing agents in raises the importance of each.

**Design choices**

- *A single roster.* People and agents appear on the same list of jobs. Each of them, human or agent, gets a defined role and the right tools to carry it out.
- *A single set of artifacts.* The whole team works from the same materials, such as one launch plan that both people and agents use.
- *A single working space.* Humans and agents work in the same place.
- *Human judgment at the top.* The most important decisions receive a person's judgment.

**Rationale for working in public.** An agent can use only what has been written down and made accessible to it; anything else, from the agent's side, does not exist. Suppose two colleagues agree in a hallway to move a deadline and neither records the change. The agent has no way to plan around the new date. The team therefore does its work in public and gives agents broad context.